The comps-analysis skill, which Anthropic publishes in the anthropics/financial-services repository for building comparable company analyses, instructs Claude never to use web search as a primary data source. According to the skill, web results can be outdated, inaccurate or unreliable for financial analysis, and they lack the audit trails that institutional-grade work requires. It contrasts them with MCP data sources, which it says provide verified, institutional-grade data with proper citations.